**We hardcoded 1,568 in the function that maps Claude's click points back onto the original image. If that's wrong for Haiku 5.5, won't we get an error?**

You won't, and that is the risk. Rescaling point or bounding-box coordinates with the wrong limits can produce wrong positions with no error at all.

The 1,568 figure comes from the standard image tier used by Claude Haiku 4.5 and earlier Haiku models, which downscales images above 1,568 pixels on the long edge or 1,568 visual tokens. Claude Haiku 5.5 uses the high-resolution tier, which downscales above 2,576 pixels on the long edge or 4,784 visual tokens. Update both limits in your rescaling function, the long-edge one and the visual-token one, for requests to `claude-haiku-5-5`.